**Denying a tool call from the loop itself**

*Can I reject a call while iterating over the Claude tool runner, without touching the tool function? TypeScript.*

Yes, with a take-over, which some SDKs' beta tool runners support. Inspect the tool call in the message that the runner yields, then send the assistant message and a `tool_result` for every call yourself. In TypeScript, where `message` is the yielded message and `toolResults` holds your results:

```typescript
runner.pushMessages(
  { role: "assistant", content: message.content },
  { role: "user", content: toolResults }
);
```

This stops the function only if every call gets a `tool_result`. Push just the assistant turn and the tools still run. Limit the number of turns as well. Python and C# still run the function after a take-over, and Go has none.